The Wispr Flow integration in the Claude marketplace includes four task tools. Its listing describes Claude creating, updating and searching a user's action items, and the tools named for tasks are these:

```
add_task
get_task
search_tasks
update_task
```

They are four of the 16 tools that the integration exposes to Claude.